**Read-only mode is on, so nobody can touch our Claude Tag Bundle's plugins outside my pipeline. Can I skip the read before each update?**

Keep the read. Read-only mode doesn't stop a person from editing a Bundle's plugin list in claude.ai. The list can also grow when someone connects a credential, because for some services claude.ai then adds Anthropic's plugin for that service. Update Bundle Plugins removes whatever you leave out, so pushing your saved copy would delete those additions. With the Claude Tag API (beta, Claude Enterprise only), call Get Bundle Plugins first, merge in the plugins added since your last request, and then send the combined list.